**If I give Claude Desktop on 3P an empty folder allowlist, is the agent completely cut off from the disk?**

Mostly, with exceptions. Setting `allowedWorkspaceFolders` to `[]` in the managed configuration of Claude Desktop on third-party (3P) means users can't attach any folders, and Code sessions don't start. The agent can still create files in its own sandbox scratch space, and it can work with the files that Claude Desktop keeps for the user, such as skills, live artifacts, and memory notes. It cannot read or write the rest of the user's filesystem directly. The gap is programs that run as the user, such as local MCP servers, plugin hooks, and mods, because the agent can still reach the filesystem through those.